**Controlling what `opus` means in a self-hosted session**

An operator who wants an alias such as `opus` to resolve to a particular model version on Amazon Bedrock or Google Cloud's Agent Platform can arrange that from the runner's environment. Unlike `ANTHROPIC_MODEL` and `ANTHROPIC_DEFAULT_MODEL`, which the runner removes, the per-family variables for pinning model versions are passed through to Claude Code sessions. They have no say over a session that names a full model ID. This holds for self-hosted environments, which Team and Enterprise plans can use in public beta.